The tunnel client's `doctor` output is one of the items to send your Anthropic account team when a troubleshooting fix for a Claude Enterprise MCP tunnel doesn't work. On a Helm install named `mcp-tunnel`, this command produces it:

```bash
kubectl -n mcp-tunnel exec <pod> -c tunnel-client -- \
  /tunnel-client doctor --config /etc/tunnel-client/config/tunnel-client-config.yaml
```

Include the tunnel ID and domain, the time of the failure, and the log lines. Review those lines before sending anything, since logs can hold sensitive data.